Roughly eight hours of work with Claude replaced what would otherwise have been an engineering ticket and an estimated two to four weeks of development at Jamf, the Apple device management and security company. Anthropic's customer story reports that Jamf's AI program team spent those hours pulling together four inputs, namely Okta, the company's learning management system, usage reports, and Jira, and turning them into one self-contained HTML dashboard. That dashboard is the interactive AI Department Scorecard, which the leaders of all 16 departments were reviewing every week when the story was published.